**Q: We're gathering inputs before running Anthropic's clinical-trial-protocol skill. What details end up in the overall description of the trial's design?**

Subsection 4.1, Overall Design, of a protocol drafted with this anthropics/healthcare skill identifies the study as an interventional clinical trial and states:

- the phase: Phase 2 or 3 for drugs, Pivotal for devices, or N/A
- whether it is randomized or single-arm, and controlled or uncontrolled
- the blinding level (open-label, single-, double- or triple-blind) and who is blinded
- the allocation ratio, such as 1:1, and any stratification factors

It then describes each arm by intervention, dose and duration, and gives the approximate number and geographic distribution of sites. Enrollment, treatment, follow-up and total durations are included, along with the sample size per arm and in total.